**Turning a local image file into `data` for a batch request**

The `data` field of a base64 image block in a Message Batches API request takes a string, while an image on disk is raw bytes. Python bridges the two in four moves: open the file with mode `"rb"`, read it, base64-encode what was read, and decode the result as UTF-8. Encoding is the job of `base64.b64encode`, and `.decode("utf-8")` produces the final string. Here `image_path` points to a JPEG file.

```python
import base64

with open(image_path, "rb") as image_file:
    binary_data = image_file.read()
base64_string = base64.b64encode(binary_data).decode("utf-8")

image_block = {
    "type": "image",
    "source": {"type": "base64", "media_type": "image/jpeg", "data": base64_string},
}
```